**Our config file still has an old GitHub repo name in it. I assumed the Claude Tag API would follow the rename when adding it to a Bundle.**

It refuses the old name. In the Claude Tag API (beta, Claude Enterprise organizations only), an added entry that is a repository's former name fails with status `400`, the code `repository_renamed`, and this message:

```text
an entry is a repository's former name; `details.current_names` gives the entry to send
```

Take the name from `error.details.current_names`, put it in place of the old entry, and send the list again. The check concerns added entries, meaning entries that aren't in the same list in a current read of the Bundle.